Twelve days after a quilting-class booking site renamed its live Claude-account login, no approval has come. The developer has an idea: upload a slightly different logo to get a fresh waiting period.

The trick doesn't work. When a live OAuth app for Sign in with Claude (a beta service) goes back to review after a change, people can usually keep signing in for a while. Only test users can sign in, however, if Anthropic declines the change or hasn't approved it after 14 days. Another change in the Claude Console doesn't restart those 14 days, so the count still runs from the rename. If two more days pass without approval, sign-in narrows to the people on the app's **Test users** list on the **Settings** tab.